Which fields should be stripped from an existing request before it is sent to Claude Fable 5.2? Some values that a request carries for sampling are answered with a 400 error by this model, whose ID is `claude-fable-5-2`. The way to avoid that failure on the Claude API is to send none of the three sampling parameters, namely `top_k`, `top_p`, and `temperature`.